A hobbyist writing a birdwatching log has never built an agent, and she assumes she must create one somewhere else and research models before testing whether Claude can reach the sample server on her desktop.

Neither is needed for the MCP tunnels quickstart on Claude Platform, a research preview feature that connects Claude to a private MCP server. The test agent is made inside the session form in the Claude Console:

1. Open the Sessions page (`platform.claude.com/sessions`) and click **Create session**.
2. In the **Agent** dropdown menu, pick **Create new agent**.
3. Type a name for the agent.
4. Keep the model that is already filled in.

From there she attaches the tunnel under **MCP servers**, selects an environment, and clicks **Create session** to start the conversation. The model field stays untouched through the whole test.